Replies in a freelancer invoicing app's CopilotKit chat land as one block after a long pause, and the developer maintains a hand-built lookup that ties each chat thread to its backend conversation.

Claude Managed Agents (beta) has an AG-UI adapter that handles both jobs in Anthropic's CopilotKit quickstart. That quickstart is a personal finance assistant at `managed-agents/copilot-kit-ag-ui` in the `anthropics/claude-quickstarts` repository. There, the adapter maps each chat thread to a managed session, the server-side agent instance that holds the transcript, runs tools in a sandbox and streams events. It also streams replies token by token, so text appears as it is produced.

Because the quickstart is a complete, runnable application, the developer can start it, see how the adapter connects CopilotKit to sessions, and follow the same wiring in place of the lookup.